**Organization** is the choice at the top of the Claude Console's Data retention page (platform.claude.com/data-controls/retention) for adding your bucket and encryption key. Switching from it to a specific workspace lets you select that workspace's **Enterprise Frontier Safeguards** card, storage and key. Both views are used to set up Enterprise Frontier Safeguards, in beta, on Claude Models on Google Cloud (Anthropic managed). Cloud Audit Logs doesn't record some edits made here: changes to storage destinations, to the policy for new workspaces, and to a workspace's storage, key, or Anthropic Human Review.